Bedrock service role authentication for Claude in Amazon Bedrock divides the work between an administrator and a developer. The AWS administrator provisions the service role and grants developers `iam:PassRole` permission on the role's ARN. The developer then calls the API, and Bedrock assumes the service role on the developer's behalf. The Amazon Bedrock documentation from AWS explains how to associate the role with requests to the `bedrock-mantle` endpoint.